**Isn't it one Agent Skill per request?** *I've been splitting a job into separate Claude Messages API calls, one for the spreadsheet and one for the slides, because I thought that was the rule.*

No such one-Skill rule exists. The `container` parameter of a Messages API request accepts a `skills` list, and a single request can carry up to 20 Agent Skills. Your two fit easily, as in this Python argument:

```python
container={
    "skills": [
        {"type": "anthropic", "skill_id": "xlsx", "version": "latest"},
        {"type": "anthropic", "skill_id": "pptx", "version": "latest"},
    ]
}
```

The ceiling of 20 applies to each request. Keep the code execution tool in the `tools` array, since Skills require it however many you list.